**One sampling field has no valid value once Claude thinks**

With thinking on, Claude Opus 4.5, Haiku 4.5, Opus 4.6 and Sonnet 4.6 still allow restricted values for two of the three sampling parameters under Claude API version `2023-06-01`. The third has to be dropped entirely, and that one is `top_k`. This fragment returns a 400 error on Claude Opus 4.6:

```json
{"thinking": {"type": "adaptive"}, "top_k": 10}
```

Without thinking, the same model accepts any number from 0 up. Claude Mythos Preview and models from Claude 4.7 onward always reject the field.